**Q: I assumed that BigQuery's REST API would hand back integer columns as JSON numbers and booleans as JSON booleans. Is that how rows come through?**

No. Every row value is a string inside `{"v": "..."}`, whatever the column type. The bigquery-api skill's reference in `anthropics/claude-tag-plugins` gives these examples: an `INT64` is `"42"`, a `BOOL` is `"true"`, and a `TIMESTAMP` is a float seconds-since-epoch string such as `"1.7234567e9"`.

Arrays and structs add nesting:

```
{"v": [{"v": ...}]}     # repeated field
{"v": {"f": [...]}}     # struct
```

Because the JSON form doesn't reveal the column type, the reference advises: "Parse with the schema, not by eyeballing." Use each column's declared type to decide how to convert its string.